With the web search tool in a Claude API request, a supported model such as Claude Opus 5.6 searches when the answer depends on information that is current, changing or outside its training data. Four kinds of request fit that description:

- recent events, news or announcements
- current prices, rates, scores or statistics
- information about specific organizations, people or products that might have changed
- explicit requests to search or to look something up